A freelance developer is writing a Claude Code slash command that sets up new client projects. The person running it already knows the project's name, but has to think through several design options with trade-offs, and she cannot decide whether to take everything on the command line or prompt for everything.

The interactive-commands reference of the command-development skill, in the plugin-dev plugin of the anthropics/claude-plugins-official repository, recommends doing both in the same command. Arguments carry known values such as the name. The AskUserQuestion tool, which shows multiple-choice questions with a description for each option, handles complex choices that require explanation.

```markdown
---
argument-hint: [project-name]
allowed-tools: AskUserQuestion, Write
---

Setup for project: $1

Now gather additional configuration...

Use AskUserQuestion for options that require explanation.
```

She passes the name as an argument and leaves the design decisions to questions.